Farmers in a growers' cooperative get crop-rotation suggestions from a tool that never changed its capability setting on Claude Sonnet 4.6. They are happy with the quality. The maintainer wonders which setting gives roughly the same smarts on Claude Sonnet 5, and guesses that an identical default means an identical result.

The setting is the Claude API's effort parameter, which tunes intelligence against token spend. It defaults to `high` on both models, yet the label doesn't mean equal intelligence. As a rough mapping, Claude Sonnet 5 at `medium` is comparable to Claude Sonnet 4.6 at `high`, and Claude Sonnet 5 at `high` is comparable to Claude Sonnet 4.6 at `max`.

To stay near today's level, the maintainer can try `medium` on Claude Sonnet 5. Keeping the default lands closer to the older model's `max`. Because the mapping is approximate, benchmarks should pair settings by observed thinking length.